**Six Anthropic-set claims: `iat`, `nbf`, `exp`, `jti`, `workspace`, `platform`**

Anthropic sets each of these in a workload authorization grant, the short-lived JWT for a Claude Managed Agents agent (beta, available by request). `iat` is the issue time, `nbf` the not-before time, `exp` the expiry time and `jti` a unique ID. `workspace` is the ID of the workspace the session runs in, and `platform` is `managed_agents`.

```json
{
  "iat": 1796745600,
  "nbf": 1796745585,
  "exp": 1796745645,
  "jti": "K7QZ3M2XVBN4WJ5RT6YHCD2PLE",
  "workspace": "wrkspc_01JwQvzr7rXLA5AGx3HKfFUJ",
  "platform": "managed_agents"
}
```